**We attested a control as Failed, its review date passed, and now `status` reads `not_attested`. Did we lose data?**

No. For a newest stored `attested`, `changed`, or `renewed` activity with `control_failed`, the Compliance API Security posture comparison treats a `null` `attestation` as Expected when `status` is `failed`, any status the automatic check gives, or, from the end date (`review_date`, in UTC) on, `not_attested`. Act once when `status` leaves `failed` from that date on.

The reverse case does signal a gap. If `status` is `failed`, `current_value` is `null`, and your newest activity is absent or has a value other than `control_failed`, your store lacks an attestation as Failed. That is a Look into: follow the placeholder rules, which begin by reading the Activity Feed again, and act once when `status` leaves `failed`.